**A regional carrier's prototype is missing a step**

A regional airline has a working messaging bot on Claude. Travelers write things like "can I bring my cello on Friday's flight?" and the bot is given schedules, baggage rules and the traveler's reservation. Replies go straight to the screen, and off-topic requests still get answered. The team wants the bot classified as non-promptable, one of the two classifications (the other is promptable) that Claude Platform assigns by what end customers can do.

An airline support assistant can take questions in customers' own words and still be non-promptable, because of limited output, when three things hold:

- Answers are drawn only from the airline's flight data, policies, and the customer's bookings.
- Each answer is checked against those sources before display.
- Other requests are declined.

To match that example, the team adds a check between Claude's reply and the screen, and makes the bot decline unrelated requests.